**Briefing for a finance partner: where session cost figures come from**

Session budgets on a self-hosted Claude Managed Agents server are measured against a cost that the server computes from its own price settings. Two settings supply those prices.

The first is `pricing.models`, a map from model ID to an `input` price and an `output` price, both in US dollars per million tokens. With no entries, the server applies Anthropic's list prices as they stood at the server's release. An override is selective: repricing one model leaves all unlisted models on their defaults.

The second is `pricing.session_runtime_per_hour`, also available as `CMA_PRICING__SESSION_RUNTIME_PER_HOUR`. It is the US-dollar price for each hour that a session runs. Its default is `"0"`, so running time is priced at zero until someone sets a figure.

Here is a file that prices a custom model and sets 50 cents per running hour:

```yaml
pricing:
  models:
    acme-sonnet:
      input: "3"
      output: "15"
  session_runtime_per_hour: "0.50"
```

Each price is quoted, which the settings file calls for. Note the units as well: these prices are in dollars, whereas a Managed Agents budget amount is in cents, so a budget of "500" means $5.

One gap blocks budgeting altogether. If even one model in a session has no price, that session can't be given a budget. This matters for IDs that operators added or mapped: any such ID that doesn't begin with a known model's ID, like `acme-sonnet` above, needs its own `input` and `output` entry.